`artifact_connectors_enabled` is a settings update type in the Claude Compliance API that records a change to the organization setting letting artifacts use connectors. `third_party_interactive_content_enabled` is another such type, recording a change to the setting that lets Claude display maps, images and other visual content from third-party services. `GET /v1/compliance/activities` returns each of them in the `updates` array of a `ClaudeOrganizationSettingsUpdated` activity, with optional boolean-or-null `current_value` and `previous_value` fields.